For a story on school funding, a local reporter named Owen has a CSV of district budgets and a JSON file of enrolment counts. He wants the two combined so he can see spending beside pupil numbers, and his editor wants the outcome as an Excel file.

The supersql-data-files skill, part of the Supersql plugin in the Claude marketplace, covers asking CSV, Excel, Parquet and JSON files questions in SQL. Its listing names five things a person can do: add a file, see its columns, answer a question from it, join two files, and get the result as another kind of file. Owen would add both files and look at their columns to find the district field they share. He would then join them, ask his spending question, and request the result in the file type his editor wants.